To reproduce a bug, a freelancer copies a saved conversation from a client's travel-refund bot, reasoning included, and replays it with a personal API account. The request succeeds, so the freelancer assumes the replay was faithful.

It may not have been. The bot runs on Claude Sonnet 5.5, and as announced on September 28, 2026, thinking blocks (the parts of a response that hold the model's reasoning) produced by that model worked only in the account that produced them or in an account linked to it. When a different account sent one, the Claude API dropped the block before the model saw it. The request still succeeded, so no failure signaled the loss.

For a replay that keeps the blocks, the freelancer needs the client's account or one linked to it. Thinking blocks from models earlier than Claude Sonnet 5.5 were not affected.